An `anthropic-beta` header value that the Claude API does not accept produces a 400 `invalid_request_error` with this message:

```
Unexpected value(s) `<value>` for the `anthropic-beta` header.
```

The text is ambiguous about the cause. The API sends it word for word when the value does not exist and when the value is not enabled for your organization. Reading the message alone cannot settle which of the two applies to your request.